Whether the target is a site, a web app, a desktop application, an iOS or Android app, or a store, one plugin in the Claude marketplace says that it covers the work. Those six targets are named in the listing for Human Design, a plugin meant for interfaces that look made by a person for the product rather than generated.